**Running results and final results in a Claude async tool loop**

A running result is a `tool_result` with `"status": "running"`, and it tells Claude that a call has started and is unfinished. In Anthropic's Python example loop for async tools on the Messages API, a call to the slow tool `run_tests` starts the work in the background and gets this answer right away:

```python
{
    "type": "tool_result",
    "tool_use_id": tool_use_id,
    "content": f"Started the tests of {package}. They are still running.",
    "status": "running",
}
```

The quick tool `list_packages` is handled differently. It receives its final result immediately, even while the tests are still running.